The maintainer of an open-source SDK added support for fetching agent workflow instructions from servers, then wrote his own checks from his own reading of the rules. He worries that those checks only confirm his interpretation.

Shared scenarios exist for this. Skills conformance scenarios for the Model Context Protocol (MCP) Skills extension were merged on September 11, 2026, through pull request 330 of the modelcontextprotocol/conformance repository, at https://github.com/modelcontextprotocol/conformance/pull/330. The Skills extension is how agent skills, which are structured instructions for agent workflows, are discovered and consumed through MCP. The Skills Over MCP Working Group lists that merge as a completed milestone, and it counts SDK and host implementations that pass the applicable conformance scenarios as a measure of success. He should start from pull request 330 and work out which scenarios apply to his SDK.